# Design note: a Claude Tag bundle's places control repository reach

Claude Tag separates two questions when an admin grants GitHub repositories through a bundle. **What's in it** records which repositories the bundle holds. **Where it applies** records its places, and those places decide which channels can use the repositories. Bundles live on the **Bundles** tab under **Claude's access** in **Organization settings > Claude Tag** (claude.ai/admin-settings/claude-tag), where **Add** creates a new one.

Places come in three sizes. The switch in the **Slack** row applies the bundle in every workspace and channel. The switch in a workspace's row applies it in that workspace. A single channel is added with **Add place**: choose the channel under **Where** and click **Add**. Whichever you use, finish with **Save changes**.

The consequence is that holding a repository in a bundle doesn't make it available everywhere. Suppose a bundle named "Payments" holds `billing-api` and applies only to #payments. Someone in #growth who asks Claude to work on `billing-api` gets no access from that bundle, because a repository granted in a bundle that doesn't apply to a channel isn't reachable there.

To see how grants and places line up, open **GitHub** on the **Claude's connectors** tab under **Claude's access**. Besides the count of GitHub accounts the Claude GitHub App is installed on, the page has an **Access from** table covering both repositories picked for a place and repositories held by bundles. For `billing-api`, **Set by** would name "Payments" (a direct pick reads **Here**), and **Used at** would name where the grant applies.